**Surely the tier cap email and the org spend limit email on Claude Platform on AWS go to the same people? And can I just target admins?**

The two lists differ by one address. When the organization spend limit that you set stops requests, only your organization's **Email recipients** are notified. When your usage tier's monthly spend cap stops them, the notice goes to those recipients and also to the email address used at AWS Marketplace sign-up.

Targeting a role isn't possible. Role-based recipients, such as all admins, aren't available on Claude Platform on AWS. Anyone who should hear about the organization limit needs their address in **Email recipients** under **Organization limit** at `platform.claude.com/spending/spend-limits`.